Every time an IT administrator announces a new tool, he spends a week answering tickets about sign-ups, access keys and settings files. He would like the next launch to generate none.

Stripe's approach to Claude Code, described in Anthropic's customer case study, removes those steps from the engineer. Stripe built its own internal distribution mechanism. Through it, Claude Code is pre-installed on every engineer's laptop and every development box, and it comes pre-configured with the rules, the tokens and the authentication. Scott MacVicar, Stripe's developer infrastructure team lead, said: "It just works out of the box so no one has to go make an account or read all the configurations." The same philosophy covers all of Stripe's developer tooling: the infrastructure team handles the complexity, so engineers don't spend time on manuals or on working out ideal configurations.